A backend developer at a recipe website is sketching how a cook's rough notes should become a publishable recipe page. He knows that several things must happen to the text with Claude's help, but his whiteboard is a tangle of arrows.

A chaining workflow gives him a simple shape to draw. In this pattern, which splits a large task into smaller sequential subtasks, the input passes through a series of processing tasks in order, and the final output appears after the last one:

```
Input -> Processing Task 1 -> Processing Task 2 -> Processing Task 3 -> Output
```

Mapped onto his project, the input is the cook's notes. Task 1 has Claude list the ingredients and steps, Task 2 has Claude write them up as a recipe, and Task 3 has Claude tidy the wording. The finished recipe page is the output.